Medical billing codes interact in awkward ways, and a developer at a HIPAA-enabled organization wants Claude to work through each case step by step before proposing a code. Unsure what is allowed, he has been splitting every case into tiny single-step requests.

Thinking covers this need. It lets Claude reason through a problem before answering and keeps that work apart from the answer. Thinking is HIPAA eligible on `/v1/messages` requests with `thinking`. Thinking titles, the short status lines shown while Claude thinks, are the exception: they aren't eligible, and sending their beta header `thinking-display-titles-2026-12-01` from a HIPAA-enabled organization returns a 400 error.

This Python request to Claude Opus 5.6 uses thinking with no titles header:

```python
client = anthropic.Anthropic()

response = client.messages.create(
    model="claude-opus-5-6",
    max_tokens=16000,
    thinking={"type": "adaptive"},
    messages=[{"role": "user", "content": "Which of these two codes applies, and why?"}],
)
```